A staff scientist is training two new hires. One will analyze gene activity in individual cells, and the other will reanalyze sequencing data that other labs have made public. He wants to give each a clear order of steps.

Anthropic's Bio-Research plugin lists a common workflow for each.

In Single-Cell Analysis, the first hire runs quality control (QC) on the scRNA-seq data, then uses scvi-tools, the plugin's deep learning toolkit for single-cell omics, for integration, batch correction and cell type annotation.

In the Sequencing Pipeline workflow, the second hire downloads public data from GEO/SRA, runs nf-core bioinformatics pipelines for RNA-seq, variant calling or ATAC-seq, and verifies the outputs. The plugin's Nextflow Pipelines skill supplies those pipelines as `rnaseq`, `sarek` and `atacseq`.